**MCP App reloads in Claude**

An MCP App starts from its HTML whenever it loads again in Claude. An MCP App is an interactive interface displayed within Claude's conversational flow, and a fresh load begins from the markup the developer supplied. The consequence for developers is that anything the app needs to keep must be stored on their own server. If a user presses "Mark complete" and that result has to last, the server is the place to record it.